**`workflows: {"type": "disabled"}`: scope of the exception**

In the `multiagent` block of a Claude Managed Agents (beta) agent, this setting turns dynamic workflows off:

```python
"workflows": {"type": "disabled"}
```

The Python dictionary entry above is an exception intended for one case: a single agent delegating a question's reading to copies of itself. It does not extend to teams. A requested team of helpers or specialists is treated as a team and keeps workflows on, even when it works on one item at a time.